The Investment Banking Plugin from Anthropic's anthropics/financial-services repository can be installed in either of two ways. The first is to run the `claude` command with the `--plugin-dir` flag set to the path of the plugin's folder:

```bash
claude --plugin-dir /path/to/investment-banking
```

The second is to copy the plugin into the project's `.claude-plugin/` directory.